**Q: How does the applying-brand-guidelines skill format dates and money for different regions?**

Its sample REFERENCE.md, in Anthropic's claude-cookbooks repository, gives three date formats and three currency displays for the fictional Acme Corporation.

| Convention | Date format | Example |
|---|---|---|
| US | Month DD, YYYY | January 15, 2025 |
| UK | DD Month YYYY | 15 January 2025 |
| ISO | YYYY-MM-DD | 2025-01-15 |

For currency, USD is shown as $1,234.56, EUR as €1.234,56 and GBP as £1,234.56. The euro example swaps the separators used in the other two: a period marks the thousands and a comma comes before the decimals.